`SendLoop` is the method of the Zoom plugin's `VirtualMic` example that delivers audio to a Zoom Video SDK session on Windows. It works in 20 ms chunks, each holding 640 16-bit samples at 32000 Hz, and it runs while the flag `m_sending` is set and the pointer `m_sender` is valid. Any result other than `ZoomVideoSDKErrors_Success` is printed.

```cpp
while (m_sending && m_sender) {
    // ... fill buffer ...
    ZoomVideoSDKErrors err = m_sender->send(
        buffer,
        BYTES_PER_CHUNK,
        SAMPLE_RATE
    );
    if (err != ZoomVideoSDKErrors_Success) {
        std::cout << "Audio send error: " << err << std::endl;
    }
}
```